**Q: When a Claude for Manufacturing skill needs a rate, where does it look first, and can different skills do it differently?**

They can't. The plugin's `secret-config.md` says that every skill needing a rate "resolves it in this order, and no other," and tells skills to link to that file instead of restating the order.

1. The `MFG_*` environment variable, such as `MFG_LABOR_RATE`, comes first if it is set.
2. A confirmed rate in the plant's rates file comes second and is priced with no label.
3. A placeholder, meaning an unconfirmed value in the same place, comes third. The skill prices on it and labels it.
4. If nothing exists, the skill blocks the line that the rate feeds.